**How an edited bootstrap configuration reaches running apps**

Editing what a bootstrap server returns doesn't alter an open copy of Claude Desktop on first sight. The app needs to see the new values twice, with the confirming check coming roughly 30 seconds after the first and matching it. From there, each setting follows one of three paths: only after a restart, immediately but with a restart still requested, or with no restart at all. The mechanism that fetches the organization's per-user JSON again while the app runs is the background re-check.